**Validating an MCP schema that omits `$schema`**

A schema in a Model Context Protocol (MCP) message may leave out the `$schema` field that would declare its dialect, meaning the version of JSON Schema it is written in:

```json
{
  "type": "object",
  "properties": {
    "name": { "type": "string" },
    "age": { "type": "integer", "minimum": 0 }
  },
  "required": ["name"]
}
```

MCP 2026-07-28 assigns such a schema a default dialect. Every implementation is required to support that dialect at minimum, implementors are advised to choose it, and any further dialects an implementation handles should be documented. The dialect in question is JSON Schema 2020-12.